**Report wording that doesn't match the Microsoft console**

An accounting firm's developer groups Claude Enterprise uploads by the classification name that comes back with each file. Reviewers complain that the names in his report don't match the ones they see in Microsoft Purview.

The report uses `label_name` from the Compliance API, which returns Microsoft Purview sensitivity labels (MIP labels) in `purview_sensitivity_labels`, in beta for Claude Enterprise organizations. That value is the name stored in the file, and it can differ from the label's display name in Microsoft Purview.

The better key is `label_id`, the label's GUID, which every label entry has. To map each `label_id` to its display name, he lists the organization's labels in Microsoft Purview and keeps the result as a lookup table. The report then groups by `label_id` and prints the display name from the table. The same lookup covers entries with no `label_name`, including those read from the Activity Feed.